# Decision guide: choosing and counting scaffolds for a math problem

This guide follows the math reference of Anthropic's `k12-lesson-differentiation` skill, which has Claude adapt a lesson into Below, At and Above tiers. A scaffold is a support that helps a below-level student think through the problem.

**Decision 1: Which visual model fits the concept?**

| If the concept is | The primary visual model is |
|---|---|
| Part-whole / additive reasoning | Tape diagram or part-whole diagram |
| Multiplicative / ratio / rate reasoning | Double number line or ratio table |
| Fractions as quantities on a number line | Number line |
| Area / multiplication structure | Area model or array |
| Proportional relationships / linear functions | Table of values or coordinate graph |
| Algebraic structure / equation reasoning | Equation balance model or variable representation |
| Geometric relationships | Labeled diagram with annotated parts |

**Decision 2: Does the problem need a second scaffold?**

Claude is instructed to settle on one primary scaffold first. A second goes in only if it brings a genuinely different mode. When it would do the same cognitive work as the primary, it is dropped.

**Decision 3: Does the support count toward the cap?**

Embedded scaffolds are capped at 1–2 per problem, and where a support sits decides whether it is counted.

- If it is embedded, meaning printed on every problem (an organizer, sentence support or hint text), it counts.
- If it is header-level, such as a vocabulary box or sentence supports at the top of the worksheet, it does not count.
- If it is teacher-side, such as manipulatives on request or conferring prompts, it does not count.